**Glossary: events that a Claude Managed Agents client must interpret**

A session in Claude Managed Agents (beta) communicates through events.

**Event stream.** The feed of a session's events, at `GET /v1/sessions/{session_id}/events/stream` or `ant beta:sessions:events stream`. Python opens it with `client.beta.sessions.events.stream()` and Rust with `client.beta().sessions().events().stream()`. Ruby (`client.beta.sessions.events.stream_events()`) and Go (`client.Beta.Sessions.Events.StreamEvents()`) add "events" to the verb. C# uses `client.Beta.Sessions.Events.StreamStreaming()`, Java `client.beta().sessions().events().streamStreaming()` and PHP `$client->beta->sessions->events->streamStream()`.

**`agent.message`.** Text from the agent, which a client can display.

**`agent.thinking`.** An event with no text. On some models, such as Claude Opus 5.5, it can arrive in place of `agent.message` when the agent writes a longer passage between tool calls, so that passage might never reach your client. An app that shows progress updates to users should prompt the agent to hold each update to one short sentence.

**`agent.custom_tool_use`.** A request to run one of your custom tools. Your handler runs in your event loop in response to it. Local files that the agent reads take a different route: they are uploaded through the Files API and mounted as `resources` (C#, Go: `Resources`).

**`session.status_idle`.** The signal that the agent has nothing more to do. It doesn't always mean success. Inspect `stop_details` and `stop_reason` (Java, PHP: `stopDetails`, `stopReason`; C#, Go: `StopDetails`, `StopReason`); the type `refusal` on either one marks the turn as refused. When a refusal gives no details, it can resemble a normal end of turn.